`EmailAPI` lets a listener in the email-agent demo of Anthropic's claude-agent-sdk-demos repository query the mailbox directly. Listeners are event-driven TypeScript scripts, and one imports the class from `"../../email-api"`, creates an instance and calls `searchEmails` with a Gmail query in `gmailQuery` and a `limit`. In the `daily_summary` example the query is `"is:unread"` and the limit is 100, so at most 100 unread emails come back.

```typescript
import { EmailAPI } from "../../email-api";

const api = new EmailAPI();
const unread = await api.searchEmails({
  gmailQuery: "is:unread",
  limit: 100
});
```